**Q: How do I play my own audio into a Zoom Video SDK session from a Linux program?**

Implement `IZoomVideoSDKVirtualAudioMic`, the virtual microphone interface for injecting audio. The Zoom plugin's Video SDK Linux guide shows four callbacks. `onMicInitialize` receives an `IZoomVideoSDKAudioSender*` and stores it, `onMicStartSend()` is where sending begins, `onMicStopSend()` can stay empty, and `onMicUninitialized()` sets the stored sender to `nullptr`. Audio goes out through `audio_sender_->Send(data, len, sampleRate)`, called only when the sender is non-null.

```cpp
class MyAudioMic : public IZoomVideoSDKVirtualAudioMic {
public:
    virtual void onMicInitialize(IZoomVideoSDKAudioSender* sender) override {
        audio_sender_ = sender;
    }
    virtual void onMicStartSend() override {
        // Start sending audio frames
    }
    virtual void onMicStopSend() override {}
    virtual void onMicUninitialized() override { audio_sender_ = nullptr; }

    void SendAudio(char* data, unsigned int len, int sampleRate) {
        if (audio_sender_) {
            audio_sender_->Send(data, len, sampleRate);
        }
    }

private:
    IZoomVideoSDKAudioSender* audio_sender_ = nullptr;
};
```